Claude Code can take an issue all the way to a pull request (PR) from a single request. The developer names the issue and asks for the fix, the commit and the PR together, as in the "Open a PR" template from the Claude Code communications kit:

```
fix [issue], write a conventional commit, and open a PR with a summary
```

The placeholder [issue] is replaced with the actual issue to be fixed.